Primary care, vascular, gastrointestinal, rheumatology, and neurology are the five specialties slated for new AI screening deployments in Texas by the end of 2026. The purpose is to help health systems across the state find patients who are eligible for evidence-based treatments. This plan extends cardiology results at the University of Texas Medical Branch (UTMB) and is the system-wide expansion of the Claude-powered initiative run by the University of Texas System with Qualified Health, as Anthropic's customer story describes it.